Somewhere to send customer traffic, a way to attribute each request, and a person with authority to agree: a company needs all of these before giving its customers zero data retention (ZDR) on Claude. Concretely, that means an organization for those customers' traffic (its own usage might belong in another), a user profile ID on their requests (on cloud platforms, after checking what to link first), and an admin able to accept. Getting the terms needn't wait for the organization or the IDs. These are the prerequisites for end-customer ZDR.